**Definition mistakes that keep a Claude Code plugin hook from firing**

No load error and no activity from a plugin hook in Claude Code can come down to how the hook is defined. Capitalization is one thing to verify, because Claude Code treats hook event names as case-sensitive: the spelling has to be exactly `PostToolUse`, for instance. The tool name is the other. For an event tied to tools, `PostToolUse` among them, confirm that the tool's name is matched by the hook's `matcher`.